# How to migrate Go code from a thinking budget to adaptive thinking

Go programs written for older Claude models enable thinking, Claude's internal reasoning, with a token budget. This guide moves such a program to Claude Fable 5.2 (`claude-fable-5-2`) using the Anthropic Go SDK.

**1. Find the budget call.** It looks like the line below, inside `anthropic.MessageNewParams`. On older models the number must be 1024 or more and under `MaxTokens`.

```go
Thinking: anthropic.ThinkingConfigParamOfEnabled(4096),
```

**2. Remove it.** Fable 5/5.1/5.2, Mythos 5/5.1/5.2, Opus 4.7+ and Sonnet 5+ respond to that helper with a 400. Code targeting Opus 4.6 or Sonnet 4.6 should move too, because the budget form is deprecated on those two.

**3. Build the adaptive value.** Adaptive thinking lets Claude decide when and how much to think. The Go SDK has no matching `ThinkingConfigParamOfAdaptive` function, so write the union by hand:

```go
adaptive := anthropic.ThinkingConfigAdaptiveParam{Display: anthropic.ThinkingConfigAdaptiveDisplaySummarized}
params := anthropic.MessageNewParams{
    Model:     "claude-fable-5-2",
    MaxTokens: 16000,
    Thinking:  anthropic.ThinkingConfigParamUnion{OfAdaptive: &adaptive},
    Messages: []anthropic.MessageParam{
        anthropic.NewUserMessage(anthropic.NewTextBlock("How many r's in strawberry?")),
    },
}
```

**4. Keep `Display` if the program shows reasoning.** The same models that dropped budgets (Fable and Mythos 5/5.1/5.2, Opus 4.7+, Sonnet 5+) omit thinking text unless asked. `ThinkingConfigAdaptiveDisplaySummarized` is the opt-in, and without it thinking blocks on those models have empty text.

**5. Tune with effort.** With the budget number gone, combine adaptive thinking with the `effort` parameter for control over cost and quality.